**Q: Once I deploy Claude Code's Bash sandbox through managed settings, nobody can weaken it, right?**

That's not the case. There are two routes for loosening it. Developers can do so in their user settings file, `~/.claude/settings.json`, or by passing the `--settings` flag. A repository can do so through its `.claude/settings.json` and `.claude/settings.local.json` files.

Managed settings let you lock some of these settings, not all of them. For example, setting `sandbox.network.allowManagedDomainsOnly` to `true` locks the allowed domains, yet developers can still add their own entries to `excludedCommands` on top of yours. On Claude Code v2.1.285 or later you can also have some repository entries ignored. Bash sandboxing isn't a security boundary.